**Starting a reply makes the assistant disappear**

A recruiter has Claude open beside his inbox and selects Reply on a candidate's message. The compose view appears, the assistant is gone, and the task it was running has ended.

This is a known way to interrupt Claude for Outlook, the add-in that places Claude inside Outlook. Opening a draft, whether a reply, a forward, or a new email, can stop Claude even when the pane was pinned with the pin icon at its top.

If Claude is not open beside the draft, he selects the Claude button there and pins the pane again. He should pin before sending his next request, because pinning while Claude is working can also stop it. The interrupted task does not continue by itself, so he checks what Claude already did and sends the request again.